`due_date` in the claude-for-manufacturing plugin's quality register record holds the next committed date for a row, and it may be null. On the Quality Register page, a null `due_date` reads *no due date*. The contract, in the GitHub repository anthropics/claude-plugins-official, rules out both ways of scoring such a row: it is never counted as overdue, and it is never counted as on time.